**How to question a problem's hypotheses, before and after the proof**

Several of the solver heuristics in the math-olympiad plugin (solver_heuristics.md, in Anthropic's claude-plugins-official GitHub repository) examine what a problem assumes and what it asks. Three apply while a solver is stuck, and a set of four questions applies once a proof exists.

*While stuck*

1. Relax one hypothesis and ask whether the result becomes false, and where. This is the "drop a condition" move from Pólya's "How to Solve It". The place where the result fails is often the key step, because it shows where the condition is load-bearing.
2. Try a more ambitious statement. Under the inventor's paradox, the larger problem sometimes has more structure and is easier. A claim for all integers may yield sooner than the same claim for all primes if the integer version has a clean induction.
3. Begin from the goal. Ask what would imply it, then what would imply that statement, and continue. If the chain meets something that can be proved directly, reversing it gives the proof.

*After a proof is found: the Look Back phase*

4. Check the result on small cases. Confirm, for instance, that n=3 gives what the formula says.
5. Look for a different proof. A second proof serves as a verification and is often shorter.
6. Test whether the bound is tight. After proving ≤ N with a claimed answer of exactly N, find the extremal case. Failure to find one means the bound might be loose.
7. List what the proof actually used. If it needed fewer than all the hypotheses, the real theorem is stronger than the one stated.